On November 10, 2026, Anthropic's changelog for Claude carried an entry about building a spreadsheet from a prompt and editing it jointly with teammates and Claude. The entry was labeled Beta, with Claude as the product and Artifacts as the feature. Its headline gave the name of the release: "Claude Sheets is now available in beta."